**Q: Is there a size cap on the schema I give a workflow subagent in Claude Code? Mine are long.**

There is one for auto mode, the permission mode in which a classifier reviews actions, and it applies from February 16, 2027. In a dynamic workflow script, the `schema` option on an `agent()` call makes the subagent return JSON of that shape. From that date, a subagent starts in auto mode only if its schema fits within 4,096 characters. Descriptions are excluded from the count.

Over the limit, the `agent()` call resolves to `null`. `pipeline()`, which runs one subagent per list item, keeps each `null` in its results array, so a script that ends with `.filter(Boolean)` would drop those entries. Measure your longest schemas without their descriptions and trim any that exceed 4,096 characters.